The current Claude lineup and the legacy Claude Opus 5 have these base prices per million tokens:

| Model | Input | Output |
| :-- | :-- | :-- |
| Claude Fable 5.2 | $8 | $40 |
| Claude Opus 5 (legacy) | $5 | $25 |
| Claude Opus 5.6 | $4 | $20 |
| Claude Sonnet 5.6 | $2 | $10 |
| Claude Haiku 5.5 | From $0.10 | From $0.50 |

Each of the five has a 1M-token context window and a max output of 128K tokens on the synchronous Messages API.